# Troubleshooting: no skills appear after installing a Claude Code plugin

**Symptom.** You installed a plugin during the current Claude Code session, the `/plugin` panel shows it as installed with no errors, and typing `/` doesn't bring up any of its skills.

**Possible cause: the plugin hasn't been loaded into this session.** Run `/reload-plugins` at the Claude Code prompt. It reports `Reloaded:` together with how many plugins, skills, agents, hooks, and servers it loaded. If the line also says `N errors during load. Run /plugin for details.`, something failed to load. Running the command by hand was required on versions before v2.1.268 whenever an install didn't activate during the install, because such an install stayed pending until you reloaded it yourself.

**Possible cause: the count is misleading on an old version.** A summary showing `0 skills` didn't always mean that nothing loaded. Before v2.1.246, Claude Code included only a plugin's `commands/` entries in that number. A plugin whose skills were `SKILL.md` files could have them loaded by the reload while the summary still said `0 skills`.

**Possible cause: the plugin has no skills.** If someone else published the plugin and it loads cleanly, check what it contains. Run `/plugin`, open **Installed**, and open the details pane for that plugin, which lists its contents. A plugin with no skills in that list has nothing to show in response to `/`.